Three servers on Docker Compose call for 87 allowed connections, and three on Kubernetes call for 174, before a self-hosted Claude Managed Agents deployment switches away from PgBouncer transaction mode for the 0.20.0 upgrade. Those totals come from multiplying the server count by 29 (Docker Compose) or 58 (Kubernetes). Raise the limit in the database itself and also in any pool, and only afterward change how the servers connect.